**Q: We have two Claude Platform on AWS workspaces, one created in August 2026 and one in October 2026. Are the files and batches we upload kept on AWS in both?**

The answer differs by workspace. Anthropic uses AWS infrastructure to process API requests, run model inference and store workspace content, which includes prompts, outputs, files, Skills and batches. That describes your October workspace.

The August workspace falls under an exception. For any workspace created before September 18, 2026, 00:00 UTC, Anthropic might process requests, store data and run inference outside AWS. One caveat covers both of your workspaces regardless of creation date: subservices might change without notice.